High risk and medium risk are ratings that risk detection gives to agent sessions in self-hosted Claude Managed Agents. The rating reflects what the agent did and how far it got. High risk applies when the agent did something risky, found a way to do it, or attempted to. Medium risk applies when the agent tried to do something risky but was blocked. Review medium-risk sessions as well as high-risk ones.